**Q: I'm reviewing the tool names for Claude's Miro connector. I recall two diagram tools and three doc tools. Does that match?**

It matches. On the claude.com marketplace listing for the Miro connector, the two diagram tools are `diagram_create` and `diagram_get_dsl`. The three doc tools are `doc_create`, `doc_get` and `doc_update`.

```
diagram_create
diagram_get_dsl
doc_create
doc_get
doc_update
```

Diagrams and docs both appear among the content types that the listing says Claude can generate on Miro boards. For diagrams, the listing names architecture, sequence-flow, ERD (entity-relationship diagram) and user-journey diagrams as kinds that Claude can put on the canvas.